**What has to be in place before members can sign in to Claude for Government?**

*We're brand new to Claude for Government. Can I tell staff to start logging in, or is there setup to finish first?*

Hold off until two things are done. Your tenant (your agency's deployment) needs a verified email domain, and it needs a connection to your agency's identity provider. A tenant administrator handles both in the setup wizard: go to the tenant view of the web portal and select **Resume setup**. The wizard's Domains step covers the email domain, and its Single sign-on step covers the identity provider. New people also need a routing rule that places them in an organization before they can sign in, which is the wizard's Routing step.